**Forty end customers share one linked Google Cloud project. If signing zero data retention terms affects more of them than planned, we just detach the project, yes?**

No, that exit isn't available to you: a platform can't unlink a project itself. The wide effect you're worried about is also real. On Claude Models on Google Cloud (Google managed), linking a project can give zero data retention (ZDR) to every end customer in that project once your company accepts ZDR terms. In your case that could mean all forty.

Linking is what lets Anthropic match the user profile IDs on the project's requests to your user profiles, the records for your end customers. Consider the project-wide ZDR effect before your company accepts the terms, since detaching afterward isn't in your hands.